The `claude.exe` registry value that excludes Claude Desktop on third-party (3P) from Windows Error Reporting can be written by the app itself: under `HKCU` and, with the `.msix` package, under `HKLM`. Deleting a value that the app writes doesn't last, because it returns when the app or its Windows service next starts. Uninstalling leaves the values in place. To be sure that a device has the value, set it yourself in an elevated PowerShell window:

```powershell
reg add "HKLM\SOFTWARE\Microsoft\Windows\Windows Error Reporting\ExcludedApplications" /v claude.exe /t REG_DWORD /d 1 /f /reg:64
```